**What could make `helm upgrade` fail when coming from self-hosted Claude Managed Agents 0.15.0? I'd like to catch it before the maintenance window. We run `egress.mode: gateway`.**

Two requirements that arrived after 0.15.0 affect you. First, the server values file must contain `earlierNames`, and its value depends on the name of your server's Deployment:

- For a Deployment named `cma-onprem`, set it to `true`, and use the earlier object names in your commands.
- For a Deployment named `cma-server`, set it to `false`.

Keep the setting in the file for later upgrades. Second, with `egress.mode: gateway`, the sandbox values file has to name your server's Services, or `helm upgrade` fails. For an upgrade to 0.20.0, each values file also needs `release: 0.20.0` at the top level.